A developer sends a first API call to Claude Platform on AWS and opens the Claude Console straight away to see it counted. Nothing is listed yet. Reporting can trail the call by a few minutes, so this blank view is one of the known quirks of account setup. The screen where it shows up is the Claude Console's Usage page.